`budget_reached` is the `stop_reason` value that signals a spending pause in Claude Managed Agents. It appears once a session's list cost arrives at the session budget, the dollar cap on one session, or goes a fraction beyond it, so final spend can land slightly above the cap. The session is paused at that point, and it resumes when the budget is raised. Budget amounts are in cents, so "500" is $5.